How much pass rate does a coding agent lose when it is made cheaper? For long-horizon coding, Anthropic's published runs put the loss at single-digit points per step, against a substantially smaller bill for each task. Going the other way paid poorly at the extreme: a large multiple of the cost bought only a small gain. The steps in question are levels of effort, set on the Claude API through `output_config.effort` on models that expose the parameter. Unlike research work, where curves were nearly flat, coding gives up real capability here, so measure it per model on your own eval.